In turn four of a long chat with a smart-home setup assistant on Claude Haiku 5.5, a user typed their Wi-Fi password and then asked for it to be erased. The developer's handler blanks that message and resends everything else to the Claude API.

The cleanup is unfinished. When secrets, personal data, or injected text are removed from a history, every thinking block after the first place they appear has to be removed as well. Thinking blocks hold Claude's reasoning from earlier turns. Here, that means all of them from turn four onward.

On models with preserved thinking, Haiku 5.5 among them, a block is also tied to every earlier message, so blocks left after an edited message fail the prefix check and the request can get a 400 error. The price of the removal is that Claude continues without that reasoning.